**Q: Our team spends a lot of time on media plans, so I'm curious: what does the Funnel plugin offer Claude there?**

Funnel, the cross-channel marketing analytics plugin in the Claude marketplace, lists six tools with "media_plan" in their names:

- `measurement_list_media_plans`
- `measurement_get_media_plan`
- `measurement_get_media_plan_run_status`
- `measurement_get_media_plan_projected_results`
- `measurement_compare_media_plans`
- `measurement_create_media_plan`

Going by the verbs in the names, one lists plans, one compares plans, one creates a plan, and three get something: the plan, its run status or its projected results. These six account for nearly half of the 13 Funnel tools that begin with `measurement_`, and for a quarter of the plugin's 24 tools overall.